An inventory agent working in a supplier's web catalog sometimes clicks the wrong row, and no error appears. The developer's code numbers the page's elements from one again each time Claude reads the page.

That renumbering is the bug. In the browser use tool on the Claude API (`browser_toolset_20260801`), element references are tags such as `[ref_2]` that the application's executor assigns in `read_page` and `find` output. Claude holds on to them for later calls. A reference is scoped to the tab that produced it, and it stays valid until that tab navigates or its DOM changes materially.

Renumbering references already handed out for a tab silently invalidates the ones Claude still holds. The developer should track references per tab and leave the existing numbers alone until that tab navigates. A second `read_page` call on the same page then leaves `ref_2` pointing at the same node.